Context switching and background app behavior are both to be expected in web integrations with Zoom Contact Center. That warning is a hard guardrail in the contact-center/web skill of the partner-built Zoom plugin for Claude, which is published in Anthropic's knowledge-work-plugins GitHub repository. A neighboring guardrail in the same list governs how an integration stores its state, and the identifier that it names for persisting that state is `engagementId`.